`test-hook.sh` is one of the utility scripts in the plugin-dev toolkit's hook-development skill. It tests an individual hook script with sample input before that hook is deployed to Claude Code. The command takes optional flags first, followed by the hook script and then the JSON file that holds the test input:

```bash
./test-hook.sh [options] <hook-script> <test-input.json>
```